With `organization_data_location_unknown`, the Compliance API reports a delete that removed nothing, and a retry will not change the outcome. The code appears on a 503 from the project delete or the file delete in the new projects experience, with this body:

```text
Anthropic cannot establish where an organization's data is stored, so nothing was deleted.
```

Its `x-should-retry` header is always `false`, so resending returns the same response. If you still need the content deleted, contact your Anthropic representative and include the `request-id` response header.